**Audit checklist: restrictions and MCP servers before moving Claude Code to the Enterprise Admin Console**

Use this list when computers will keep their managed settings after developers sign in to your console-managed organization.

**1. Leave existing rules where they are.** These local settings stay active next to your console settings:
* Permissions: `permissions.allow`, `permissions.deny`, `permissions.ask`, and Auto mode's deny rules
* Models and MCP: `deniedModels`, `deniedMcpServers`, `disabledMcpjsonServers`
* Sandbox: `sandbox.network.deniedDomains`, `sandbox.filesystem.denyRead`, `sandbox.filesystem.denyWrite`
* Blocked marketplaces

**2. Record each computer's Claude Code version.** On versions earlier than 2.1.337, sign-in deactivates the local `permissions.allow`, default permission mode, `agent`, `skillOverrides`, and `statusLine`. It deactivates `allowedMcpServers` too, except where the computer also sets `allowManagedMcpServersOnly`.

**3. Read the local `allowedMcpServers` list before turning off Allow local MCP servers.** Local servers named there continue to run with the switch off, with or without `allowManagedMcpServersOnly`. That ends only if your console JSON has its own `allowedMcpServers` list or you filled in **Allowed plugin MCP servers**.

**4. Add entries for plugin servers.** With the switch off, a local server belonging to a plugin that the managed settings turn on starts only if a `serverCommand` entry covers it. The entry belongs in the computer's list, or in your JSON's list when you have one.

**5. Search `managed-mcp.json` for `${VAR}`.** With the switch off, any server that uses it in its command or arguments needs an entry in the list that you used for step 4.